**create-cowork-plugin** is a skill in the cowork-plugin-management plugin, published in Anthropic's GitHub repository anthropics/knowledge-work-plugins. It guides a user through building a new plugin from scratch by conversation in a Claude Cowork session, and it ends by delivering a ready-to-install `.plugin` file. The skill has one environment requirement: the Cowork desktop app, with access to the outputs directory where the `.plugin` file is delivered.